**I came across the name "Innovation Catalyst" in connection with Prosper Global. Is that the joint effort with Save the Children and CARE?**

No, the joint effort with Save the Children and CARE is the Impact Alliance. Innovation Catalyst is Prosper Global's own platform. In a Q&A with Anthropic about the humanitarian organization's Claude deployment, Nayid Orozco, its AI Solutions and Delivery Manager, mentioned it separately as another effort that is taking shape. Orozco said the Innovation Catalyst platform is "weaving AI for social impact through our impact investing, innovation, and market-facing capabilities." Both came up in Orozco's answer about what is next for Prosper Global.